A support team lead keeps seeing bug tickets sit untouched for weeks because nobody has time to pick them up. Anthropic's AI-native SDLC playbook calls this traditional reactive maintenance: every ticket or incident waits on a person, a 3 a.m. alert can be missed, and a ticket can sit in the backlog.

Stage 6 (Maintain) of the playbook changes who starts the work. A trigger such as a control-band breach (a monitored metric leaving its statistical range), a ticket, a channel message or a schedule invokes Claude with no person in the invocation path. Claude diagnoses the problem, acts only through gated routes, and writes what it finds as `intent.md`, a file in the Stage 1: Plan format that re-enters the pipeline and passes through the usual stages. People still triage and review that work, but they no longer have to start it.